An eligible Claude Enterprise organization that wants to retrieve its current members' Claude Academy enrollment records programmatically has a read-only route for doing so. Reading is all that the route permits; it does not write or modify enrollments. It belongs to Anthropic's Admin API, uses the GET method, and has this path:

```
GET /v1/organizations/academy/enrollments
```